**How has Claude changed PayPal's underwriting and compliance review work?**

PayPal's customer case study on claude.com names three areas that Claude enhanced: merchant underwriting, compliance review, and deal cycles. It describes two effects. Review efficiency increased, and data that had previously been spread across multiple siloed tools was consolidated. As for speed, the case study reported that reviews which once took hours took a fraction of the time. It gives that comparison in those terms, as PayPal's reported result, rather than as an exact number of minutes.